**Worked example: matching a team's tools to the finance plugin**

Suppose an accounting team keeps its data in Redshift and communicates in Microsoft Teams. It wants to use the finance plugin from Anthropic's knowledge-work-plugins GitHub repository, which installs with two commands:

```bash
claude plugin marketplace add anthropics/knowledge-work-plugins
claude plugin install finance@knowledge-work-plugins
```

**Reading the notation.** In the plugin's files the team finds references such as `~~data warehouse` and `~~chat`. These follow the pattern `~~category`, a placeholder for whichever tool the user has connected in that category. A reference to `~~data warehouse` could resolve to Snowflake, to BigQuery or to any other warehouse that has an MCP server.

**Checking the warehouse.** The servers included for `~~data warehouse` are Snowflake, Databricks and BigQuery. Redshift is not among them, but it is listed as another option, along with PostgreSQL. A team on Snowflake or Databricks would face a different gap, since both of those entries are placeholders and their MCP URL is not yet configured.

**Checking chat.** Slack is the server that the plugin includes for `~~chat`. Microsoft Teams, this team's tool, is the listed alternative.

**Drawing the conclusion.** Neither of the team's tools is an included server, and that does not rule them out. The plugin's `.mcp.json` file pre-configures specific MCP servers, but any MCP server in the relevant category works. If the team connects an MCP server for Redshift and one for Microsoft Teams, then `~~data warehouse` refers to Redshift and `~~chat` refers to Microsoft Teams.